Finding the closest earlier consent starts with a keyword for the type of action, such as "equity grant", "bank authorization" or "officer appointment". The most recent match is the default result. Where multiple consents match closely, the user is shown a numbered list of titles and dates and asked to pick one. This search depends on a connected consents repository, and it is the procedure that Anthropic's claude-for-legal written-consent skill lays out for Claude in Step 2.